Any `putAdditional` method in the Anthropic Java SDK, whether `putAdditionalHeader()`, `putAdditionalQueryParam()` or `putAdditionalBodyProperty()`, sets an undocumented parameter on a Claude API request and carries two risks when names collide. If the name was already set on the builder, the SDK can send both values. If the client itself sets that value, as with a header, the added value can replace it. For security reasons, these methods must be used only with trusted input data.